**A Python call with no `resumption` or `betas` argument that still resumes**

The streaming call below sets neither a `resumption` parameter nor a beta header, but `claude-opus-5-6` can still continue after a pause:

```python
from anthropic import Anthropic, BetaAutoResumeMiddleware

client = Anthropic(middleware=[BetaAutoResumeMiddleware(max_resumes=3)])

with client.beta.messages.stream(
    model="claude-opus-5-6",
    max_tokens=32768,
    messages=[{"role": "user", "content": "Write a 20,000-word history of chess."}],
) as stream:
    response = stream.get_final_message()

print(response.stop_details)
```

The client handles both, resumes at most three times per turn, and returns one combined message whose `stop_details` can be inspected. Each request is billed. The piece responsible is `BetaAutoResumeMiddleware`, the Anthropic Python SDK's helper for the Claude API's Resumable Messages beta.